**Q: I'm new to Claude Code and was planning to put absolutely everything we know about our monorepo into CLAUDE.md. More context is better, right?**

Not in this case. CLAUDE.md files are context files that Claude Code reads automatically at the start of every session. Anthropic's May 2026 large-codebase article describes a layered arrangement, with a root file for the big picture and subdirectory files for local conventions. They give Claude the codebase knowledge it needs, but they load in every session regardless of the task. For that reason Anthropic advises keeping them focused on what applies broadly, which prevents them from becoming a drag on performance. Specialized workflows fit better in skills, which load only when a task calls for them.